**Q: If someone types `/standup 3`, how does my Claude Code mod get the 3? And is it undefined when they type only `/standup`?**

Read `e.args` in your `command.run` hook, the hook that handles a command your mod registered. It holds the text typed after the command name, so `/standup 3` gives `e.args` the value `3`. With nothing after the name you get an empty string, not undefined. An empty string is falsy in JavaScript, so `||` supplies a default:

```javascript
on('command.run', { command: 'standup' }, async ($, e) => {
  return { text: 'Summary for the last ' + (e.args || '1') + ' day(s): ...' }
})
```

Running `/standup 3` returns `Summary for the last 3 day(s): ...`, and a bare `/standup` falls back to 1 day.